**Continuing a session in a self-hosted test loop**

After the first reply shows up in `$E2E_REPLY_DIR/<session_id>.txt`, a test script for a Claude Code self-hosted environment sends a second message to the same session and watches that file again, since the runner's Stop hook appends to it at the end of each turn. The second message goes out as a user event, and the CLI exits after posting it. The flag for this is `--cloud` with the session ID:

```bash
claude -p "<message>" --cloud <session_id> --output-format json
```

Self-hosted environments are offered in public beta to Team and Enterprise plans.